An application that wants Claude to call its tools writes definitions that follow a schema, selects among the `tool_choice` options and handles the tool results. In the Claude API this is called tool use, and its starting page is `https://platform.claude.com/docs/en/agents-and-tools/tool-use/overview.md`. A developer who needs tool calls to be asynchronous should look for async tools, a Claude Platform topic with seven pages of its own beside the overview, including ones on errors, safe output handling and the async tool loop.